**Two deadlines: October 7 and November 4, 2026**

October 7, 2026 is the claim deadline that Anthropic set, and November 4, 2026 is the date on which the credits expire. An existing Pro or Max subscriber has two ways to make the claim. One is the page claude.ai/code/claim-credit, and the other is a command entered in the CLI (command-line interface):

```
/claim-credit
```

Both dates belong to the one-time credit, subject to terms, that accompanied the general availability of Claude Code cloud sessions.